**`Anthropic::Client.new` with no tracing arguments**

`Anthropic::Client.new`, called bare, is the last line of a minimal OpenTelemetry setup for the Anthropic Ruby SDK. The tracing work is done above it: two `require` lines load the libraries, and an `OpenTelemetry::SDK.configure` block adds a span processor. This version prints each span to the console.

```ruby
require "anthropic"
require "opentelemetry/sdk"

OpenTelemetry::SDK.configure do |config|
  config.add_span_processor(
    OpenTelemetry::SDK::Trace::Export::SimpleSpanProcessor.new(
      OpenTelemetry::SDK::Trace::Export::ConsoleSpanExporter.new
    )
  )
end

client = Anthropic::Client.new
```